One setup problem you can repair yourself, and two need Anthropic, when verifying where an Enterprise Frontier Safeguards workspace (beta, Claude Platform on AWS) sends Transcripts and Safety Cases. Seeing **Not copied to your storage** means choosing your bucket under **Safety Case and Transcript storage** on the workspace's Data retention page, then clicking **Save**. Seeing the wrong bucket, or no entry, means reaching your Anthropic account team before sending real traffic. The entry to read is **Cases, transcripts**, under **Data retention** on the Claude Console Workspaces page.